# Metrics note: labeling how each Resumable Messages response ended

An operations dashboard needs one label per response. With Resumable Messages (a beta Claude API feature) enabled, `stop_details` is on every response, so labeling takes two steps: look for a usable token, and read `stop_reason` only if there is none. This Python function works on a response parsed into a dict.

```python
def label(response):
    resumption = response["stop_details"].get("resumption") or {}
    if resumption.get("type") == "available":
        return "resumable"
    reason = response["stop_reason"]
    if reason in ("max_tokens", "server_timeout", "pause_turn",
                  "model_context_window_exceeded"):
        return "stopped_without_token"
    if reason in ("refusal", "schema_enforcement_failed"):
        return "tools_blocked"
    if reason == "tool_use":
        return "needs_client_tools"
    return "turn_ended"  # for example end_turn
```

**Why the first test is an equality.** The `token` comes with the type `available`. A test such as "not `unavailable`" would miscount `available_on_other_model`, which appears at a refusal, as well as any type added later.

**Why `max_tokens` can land in two buckets.** A stop at `max_tokens`, `server_timeout` or `pause_turn` is not proof of a token. When the token is missing, `stop_details.resumption` has another type, such as `unavailable`. `model_context_window_exceeded` shares the second bucket because it is handled as a response with no token too.

**What `tools_blocked` means.** The client must not run the tool calls in these responses. The two reasons differ in one respect: a `schema_enforcement_failed` response, which is rare, is also discarded.

**What `turn_ended` means.** A value such as `end_turn` finishes the turn.